A `switch` statement in a toy company's usage-report builder has one branch for each known session state and product, and its default branch throws an error. It passes every test today.

Such code is fragile against the Compliance API's remote session endpoints, which return cloud sessions for Claude Enterprise organizations. New statuses and product surfaces ship over time. `status` is one of `pending`, `active`, `paused`, `archived` or `failed`. `product_surface` values include `cowork_remote`, `claude_tag` and `claude_projects`, and the field can also be `null`.

The handler should be forward-compatible. Its default branch passes an unrecognized `status` or `product_surface` through as received, for example into an "other" row that shows the raw string. It accepts a `null` surface, and it ignores any field in the `GET /v1/compliance/apps/sessions/remote` response that it does not expect.